**Staging rehearsal log: first three steps of the `v1beta1` move, self-hosted Claude Managed Agents**

This example log covers a staging cluster on Google Kubernetes Engine (GKE) 1.35, where self-hosted Claude Managed Agents sandboxes move from the Agent Sandbox `v1alpha1` API to `v1beta1`.

**Preflight.** The server already runs the latest release, and that release's archive is on the workstation with its images pushed. Helm is version 3; Helm 4.1.1 or later would also qualify. We hold cluster administrator rights. Argo CD's automated sync is off and stays off until its source matches our changes.

**Step 1, both APIs.** The cluster was earlier than 1.36.3-gke.1767000, so we upgraded to that version. A later 1.36 version was the other allowed target. Note for production: GKE can't return to 1.35, which a rollback to release 0.16.0 or earlier requires. We then ran the readiness command:

```bash
kubectl -n cma get sandboxes.v1beta1.agents.x-k8s.io,sandboxclaims.v1beta1.extensions.agents.x-k8s.io,sandboxtemplates.v1beta1.extensions.agents.x-k8s.io,sandboxwarmpools.v1beta1.extensions.agents.x-k8s.io
```

It gave a `conversion webhook` error in the first few minutes, which calls for a retry. We continued as soon as it returned no error.

**Step 2, values.** The environment's sandbox values file, `cma-values.yaml`, had `gke.sandboxAPIVersion` set, and we removed it. Its `image.tag` matched the server's release. Any `image.references` needs the same check.

**Step 3, switch.** From the top directory of the server's release archive, we deleted the warm pools, upgraded the chart, and restarted the dispatcher. The restart also covers any egress gateway.

```bash
kubectl -n cma delete sandboxwarmpools --all
helm upgrade cma kubernetes/chart --namespace cma -f cma-values.yaml --wait
kubectl -n cma rollout restart deployment
```

The upgrade failed with only a conflict on `.spec.replicas`. We repeated the step with `--force-conflicts` added to `helm upgrade` and went on once it succeeded. In production, each environment takes its own namespace, Helm release, values files and `--set` options.